A law-practice software team wants staff to search matter files from Claude. They add their internal server in claude.ai, but the list of tools comes back empty, and guessing at causes has cost an afternoon.

With an MCP tunnel in Claude Enterprise, the connector's request passes several points, and checking them in order shows where it stops. The same order applies when adding the connector fails outright:

1. The tunnel stack is connected, confirmed by checking the tunnel client's connection.
2. The connector's organization lists the tunnel under **Tunnels**.
3. The tunnel has a certificate. With **Needs certificate** showing, Claude sends it no requests.
4. The connector URL's subdomain matches a route in each install.
5. The connector URL includes the MCP server's path, such as `/mcp`.

If the first four pass, the team should look at the end of the URL for a missing path.